An MP4 file can come from a Claude animation, and a PNG from a Claude whiteboard. When the destination calls for Excel or CSV, start from a sheet. For Word or Google Docs, start from a doc, and for PowerPoint or Google Slides, from a deck. Each of these pairings is among the formats offered by Export, the option for sending a Claude artifact out as a file, located in Share and in the artifact's title menu.